**`export_type` and `initiated_by_anthropic` in Claude Enterprise audit logs**

`export_type` and `initiated_by_anthropic` are the event info fields of two Claude Enterprise audit log events, `org_data_export_started` and `org_data_export_completed`. The first field, `export_type`, describes the export as all organization data. The second, `initiated_by_anthropic`, answers yes or no to whether Anthropic started the export. Both fields appear on both events, in the `event_info` column. Only Enterprise organizations have audit logs.